Approval prompts or refusals for risky actions in Auto mode could appear in Code after the update to Claude Desktop v18.57950.1 on 2026-12-08, a change marked as breaking for third-party (3P) deployments. It happened where Anthropic has ended its built-in check and one of two conditions held: the gateway blocked the provider's check, or a key was set to `false`. Administrators should first allow the provider's check through the gateway, and afterwards delete the `false` from that key, `inferenceGatewayAutoModeServerChecks`.